**Defining the noise floor for an eval hill-climb**

*"Noise floor" for an eval. Defined how?*

When you hill-climb a Claude-powered app, meaning you iterate on changes against a fixed eval, the noise floor is the half-width of the paired-difference confidence interval on your target metric. It is taken at the current n × R, where n is the number of cases and R is the number of reps. Compute it from the baseline at the rep count that baseline was actually run with. A figure for some larger rep count you might use later doesn't describe the eval you have. You then compare this half-width with the headroom (ceiling minus baseline) and with the smallest improvement worth acting on.